**Actionable instructions in plugin-dev's system prompt design guide**

The System Prompt Design Patterns guide in the plugin-dev plugin, a toolkit for developing Claude Code plugins, asks prompt authors to give an agent concrete steps. Its first good example names the tools to use and their order, and its second names the path of the file to create. Each is paired with a short command that the guide marks as wrong:

```
✅ Read the file using the Read tool, then search for patterns using Grep
❌ Analyze the code

✅ Generate test file at test/path/to/file.test.ts
❌ Create tests
```